**EFS on Claude Platform: reach of a non-promptable offering**

Enterprise Frontier Safeguards (EFS) on Claude Platform can extend to all end customers (your own customers) of a non-promptable offering, which is an offering where your product determines what Claude can be used for. Eligibility isn't required across the board. It's required only of end customers who store their own safety data and review their own Safety Cases. This rule is specific to Claude Platform; for EFS on a cloud platform, including Claude Platform on AWS, start from the requirements for each kind of offering.